Genealogy hobbyists upload scanned letters, family photographs and typed transcripts to a family-history site, which writes a narrative from them. The developer currently chops every archive into small pieces and stitches partial summaries together, and the stories lose track of who is related to whom.

Claude Opus 4.8 has a context window (the amount of material it can work with in one request) of 1M tokens, roughly 555k words on the current tokenizer. It accepts both text and images as input, so the scans and photographs can be sent alongside the transcripts. An archive that fits within 1M tokens needs no chopping. Two limits shape the design. The model produces text only, so it can describe a family tree in words but does not return an image. Its maximum output on the synchronous Messages API is 128K tokens per response.